**Passing the creation check does not prove a host is reachable**

No 400 error appears, subdomains are covered, and the root domain yields no pages or results. In Claude Managed Agents (beta), this pattern arises because the creation check treats `example.com` as inside `*.example.com`, while actual matching excludes it. It occurs when a web tool's `allowed_domains` names `example.com` and the `limited` environment has only the wildcard. To cover the site and its subdomains, put both forms in `allowed_hosts`:

```python
"allowed_hosts": ["example.com", "*.example.com"],
```